A follow-up `terraform plan` confirms that an apply with the Anthropic Terraform provider (beta) settled cleanly. Run it right after `terraform apply`, and the expected report is `No changes`.

```bash
terraform apply
terraform plan
```

If the plan proposes changes that you did not make, report them as a bug. The place for the report is the issue tracker of the provider's GitHub repository, at https://github.com/anthropics/terraform-provider-anthropic/issues.